**Is JPEG OK for computer use screenshots, or PNG only?**

Either works. Return screenshots to Claude's computer use tool as base64-encoded PNG or JPEG. If your captures are large, consider compressing them, which can improve performance. Also include relevant metadata, such as a timestamp or the display state.

A Python handler for the `screenshot` member of `computer_toolset_20260801` answers with an image block, which becomes the `content` of the `tool_result`. This version wraps PNG data that is already base64-encoded:

```python
def screenshot_content(png_base64):
    return [
        {
            "type": "image",
            "source": {
                "type": "base64",
                "media_type": "image/png",
                "data": png_base64,
            },
        }
    ]
```

Whichever format you pick, the image must already fit the model's size limits.